**Environment keys: two ways out**

An environment key in self-hosted Claude Managed Agents has the form `sk-ant-oat01-...`. One route for exposure is the server log, where a key might appear if it was passed to `cma-server-admin` instead of an ID. Search your logs and replace every key you find. The other route is the `srt` sandboxing script on your own workers, where sandbox code could read the key. For that case, set up the script and its policy again from the documentation in the new release's archive, and replace the key afterward.